**`BetaRefusalFallbackMiddleware` on an open stream**

`BetaRefusalFallbackMiddleware` is the Python name for the Claude SDKs' client-side refusal fallback middleware (beta), which retries a refused Create a Message call on models that you list. When the call streams, it writes the fallback model's events into the stream that your code is already reading. That stream carries a single `message_start`, a `fallback` block wherever one model hands over to the next, and `usage.iterations` in the final `message_delta`. The TypeScript, C#, Go, Java, PHP, and Ruby versions shape the stream the same way.